**Design note: choosing a file lifetime for a nightly Go job**

*Context.* Each night a Go job uploads `report.pdf` to the Claude Files API, and analysts ask Claude questions about it during the following day. The job uses `client.Files` in the Claude API Go SDK (1.65.0 or later, no beta header).

*Decision.* Every upload is given a 24-hour lifetime through `ExpiresInSeconds`:

```go
report, err := os.Open("report.pdf")
if err != nil {
    log.Fatal(err)
}
defer report.Close()

temporary, err := client.Files.Upload(ctx, anthropic.FileUploadParams{
    File:             anthropic.File(report, "report.pdf", "application/pdf"),
    ExpiresInSeconds: anthropic.Int(86400),
})
if err != nil {
    log.Fatal(err)
}
fmt.Println(temporary.ID, temporary.ExpiresAt)
```

*Constraints.* The value must be a whole number of seconds between 3,600 (one hour) and 7,776,000 (90 days), so 86,400 is allowed. The clock starts at the upload, not at the first question an analyst asks. Once the file is uploaded, its expiry is fixed and cannot be extended or shortened.

*Consequences.* `temporary.ID` is the `file_id` that the analysts' message requests reference, and the job saves it together with `temporary.ExpiresAt`. Storing both matters because a message request that points to an expired file fails. If a nightly run is skipped, the previous ID stops working 24 hours after its upload, and the application should compare the saved time with the clock before building a request.

*Out of scope.* The team treats the expiry only as a limit on how long an ID is usable. It is not a guaranteed-deletion control. Anyone who wants to depend on it for data handling should first read File expiration at `https://platform.claude.com/docs/en/build-with-claude/files.md`.